**One of my app's tools threw an exception mid-case, so Claude never gave a final answer. Wouldn't a placeholder row keep the results file complete?**

Leave the row out. A `/claude-api build-eval` runner sends any attempt that produced nothing scorable to a sidecar file, `errors.jsonl`, and keeps it out of `results.jsonl`. That covers tool exceptions like yours, API errors that persist after retries, cases that hit the wall-clock ceiling, grader crashes, and responses served by a different model than requested.

A placeholder does two kinds of damage. Resume works on the `(case, rep)` key, meaning case plus repetition number, so a row there marks the attempt as done and it gets skipped forever. The placeholder's score would also blame the model for what was really broken plumbing.